To check how much a third-party app has cost so far this month, cap its monthly spending, or disconnect it, an organization using linked billing goes to one place in the Claude Console: the Linked platforms page. Every app connected through linked billing appears on it. Linked billing is the beta feature in which Anthropic bills the organization directly for the Claude requests an app makes for it.